**Keeping an Anthropic API key out of a workflow file**

Writing a key straight into a workflow, as in `anthropic_api_key: "sk-ant-..."`, exposes it once the file is committed. The safe form stores the key as a GitHub Actions secret and refers to it by name:

```yaml
anthropic_api_key: ${{ secrets.ANTHROPIC_API_KEY }}
```

Never committing keys to the repository and always using secrets is the rule set out in the security best practices of the Claude Code Base Action, `anthropics/claude-code-base-action`, which runs Claude Code in GitHub Actions.